**intent.md as governance evidence**

The committed `intent.md` is the governance evidence for capturing intent in Anthropic's AI-native SDLC playbook. This proto-spec carries its author, its timestamp, and its full revision history, all logged in the Git history of the intent home (the shared, version-controlled location for intent files). The product owner approves. The accept or reject decision that sends the intent into Stage 2: Design is recorded as the merge or the closing review.